`RecordingControls` is an example TypeScript React component in the cloud recording guide for the Zoom Video SDK for Web. That guide belongs to the video-sdk skill of the partner-built Zoom plugin in the anthropics/knowledge-work-plugins repository on GitHub. The component imports `VideoClient` and `RecordingStatus` from `@zoom/videosdk` and accepts two props: `client`, typed as `typeof VideoClient`, and `isHost`, a boolean.

```typescript
import React, { useState, useEffect } from 'react';
import { VideoClient, RecordingStatus } from '@zoom/videosdk';

interface RecordingControlsProps {
  client: typeof VideoClient;
  isHost: boolean;
}
```